**Leftover data and reinstalls after removing Claude Code from VS Code**

If the Claude Code extension shows up in VS Code again after you removed it, keep in mind that the Claude Code CLI is able to reinstall it, and that you can stop the CLI from doing so. Data from the extension also stays behind after removal, and you can delete it separately. These are the two optional follow-up steps to the **Uninstall** action for **Claude Code** in VS Code's Extensions view.